Priya, a payroll analyst, opens the files of an HR assistant that her team just installed. She keeps finding words with two tildes in front of them and wonders whether someone forgot to fill in a product name.

Nothing is missing. In the HR plugin (`human-resources`) of Anthropic's knowledge-work-plugins GitHub repository, plugin files write `~~category` as a placeholder for whatever tool the user connects in that category. The file names the kind of tool, and the user's connection decides which product it is.

`~~HRIS` is one example. HRIS stands for human resources information system, and the placeholder might mean Workday, BambooHR, or any other HRIS with an MCP (Model Context Protocol) server. If Priya's team connects BambooHR through an MCP server, `~~HRIS` refers to BambooHR. At a company that connects Workday, the same text refers to Workday.